**After I send a user message to a Bedrock Managed Agents session, do I get an ID or timestamp I can log?**

The example 200 response for Send Events on Amazon Bedrock (beta, `POST /anthropic/v1/sessions/{session_id}/events`) shows both. The `user.message` returns inside `data` with the `type` and `content` you sent, and with three additions: an `id` beginning with `sevt_`, a `sent_by` object, and a `processed_at` timestamp.

```json
{
  "data": [
    {
      "id": "sevt_011CZkZGPp1iBcp4kaQSihUm",
      "content": [{"text": "Summarize claim 2291.", "type": "text"}],
      "sent_by": {
        "arn": "arn:aws:iam::111122223333:role/ExampleRole",
        "role_id": "AROAEXAMPLEID",
        "type": "role_actor"
      },
      "type": "user.message",
      "processed_at": "2026-03-15T10:00:00Z"
    }
  ]
}
```

Here the event's ID is `sevt_011CZkZGPp1iBcp4kaQSihUm` and its timestamp is `2026-03-15T10:00:00Z`.